**`user` message contents while a server-side call is unfinished**

The `user` message sent to the Claude Messages API can contain only `tool_result` blocks while any of three things is unfinished: a server tool call, an MCP connector call, or a run of Claude's code under programmatic tool calling. This matters with async tools, which let a user keep talking while a slow custom call runs. The application keeps the user's text until a response leaves none of those three unfinished, and sends it then.